When a new ticket comes in, a team needs to see what broke and how many other users ran into the same thing. Claude can be given this as a standing job: it opens the session the ticket refers to, produces a diff of the screen when it broke, and tallies who else was affected. In the Fullstory connector's listing on the Claude marketplace, this suggested scheduled task is named "bug scoping."